**`_state.json` and the `vN/` directories**

`_state.json` and the per-round `vN/` directories hold what a new session reads to resume an interrupted eval hill-climbing loop on a Claude-powered app exactly where it stopped. State is written after every round, not at the end. If the proposer/analyzer, which suggests changes, runs as its own long-lived session, its working artifacts also go under the flow directory: the traces and scores it was handed and its rationale for each change. The proposer can then be reconstructed along with the scores.